A realistic live demo persuades teams more than any architecture diagram, in Anthropic's view, and Anthropic also describes Claude as very good at working backwards from prototypes. It therefore generally advises agent builders, in all instances, to make a prototype using mock data and to show it as fast as they can. The recommendation appears in the December 2026 Notes from the Field article "Don't let infrastructure slow down your agent build."